**Reading the kind and class of an event in a remote session transcript**

To learn what sort of event a remote session received, a reader of the Claude Compliance API transcript checks a string such as `slack_message`, held in `event_kind`, which can be null. How the server classed the event is recorded separately in `authority`, with the values `human_principal`, `human_other`, `peer_agent` and `world_event`, or null. That class is not the sender's identity, which is held in `sender`, while the time is in `sent_at`. Together with `type`, these four fields make up the `delivery` object whose type is `poll_event` in the remote session messages response.